At an engineering firm, Diego automates a drafting program full of dense toolbars, and he wonders whether switching models would let him send sharper screenshots. According to Anthropic's May 2026 guide to computer and browser use, Claude Opus 4.7 supports higher-resolution images than the Claude 4.6 family. Its API limits are a maximum long edge (the longer side of the image) of 2576 pixels and a maximum total of 3.75 megapixels. The 4.6 family (Opus 4.6, Sonnet 4.6, Haiku 4.5) stops at 1568 pixels and 1.15 megapixels. The ceiling is higher on Opus 4.7 but still exists: an image that exceeds either the edge limit or the pixel limit is internally downscaled before the model sees it. Diego should therefore still resize his captures to fit both Opus 4.7 numbers.